`user`, `claude_code_user`, `developer`, `billing` and `admin` are the five organization-level roles in a Claude Console organization. All five can use the playground. `user` has nothing beyond that, `claude_code_user` adds Claude Code, `developer` adds management of API keys, and `billing` adds management of billing details. `admin` can do everything the other four can and also manages users. These names describe Claude Console organizations; a Claude Enterprise organization has a different set of roles, which includes owners and a primary owner.